**Q: Output format of discovery extraction in proposal-builder? Does it change by input type?**

No, it stays fixed. In Anthropic's Small Business plugin, the proposal-builder skill's discovery extraction step, which pulls job details out of an owner's raw material, produces the same nine lines whether a transcript, voice memo, photo, drawing or RFP came in:

```
Customer:      <who, and who signs>
Wants:         <the job, in their words>
Scope, clear:  <what is definitely in>
Scope, fuzzy:  <what is implied but not stated>
Constraints:   <access, timing, code, site conditions>
Out of scope:  <anything explicitly excluded>
Dates:         <deadlines, start windows>
Budget signal: <anything said about money>
Gaps:          <what is missing and would change the price>
```

Scope is split three ways: definite work, work that is implied without being stated, and explicit exclusions. The Customer line also records who signs.